**`group.tags` in Get Token Usage By Dimension**

`group.tags` carries a row's value for each tag listed in `group_by[]`, nested under the tag's namespace, in responses from the Claude API's beta endpoint `GET /v1/organizations/analytics/usage`:

```json
{"claude_project": {"cost_code": "CC4410"}}
```

The whole field is null unless a tag is in `group_by[]`. An individual value is null when the usage has no value for that key. Keys are matched ignoring case, so the key in a returned row can be capitalized differently from the key in the request. Organizations with HIPAA readiness enabled cannot use the endpoint.